**Signing Claude out of a service while keeping the option to return**

You might want Claude signed out of your calendar service for now and expect to sign back in at some point. A connector, Claude's link to an outside service, supports this: once signed out, its page displays a **Connect** button for a later sign-in. To do it, open the connector's page from your list of connectors, look on the page itself or in the three-dot menu, and select **Disconnect**.